**What are all the ways the Claude Tag API can hand me a 403? I'm writing a runbook.**

Split the runbook on whether `error.details.error_code` is present in the response from this beta API (Claude Enterprise organizations only).

**With a code,** the cause is the kind of key, the key's scopes, or a change your organization can't make.

**Without a code,** check two things:

- The request may have come from a Claude sandbox with restricted network access. Send it from outside the sandbox.
- Your organization may use a customer-managed encryption key (CMEK). Then any request for a Claude Tag Bundle's repositories, plugins, credentials or domain entries can return `403`, reads included. Your Anthropic account team can tell you which restrictions on Bundle changes apply.